"Using the Messages API" is the guide that the Claude Platform quickstart points to once a first request has returned Claude's answer. It teaches the patterns of the Messages API, the interface that the quickstart's sample programs call when they send Claude a user message. The quickstart puts this guide ahead of its other suggestions because every Claude integration uses those patterns. Comparing models, browsing features, reading client library references and weighing authentication methods are offered as further exploration, for when the basics feel comfortable.